Priya maintains the backend of a publishing house's manuscript-review tool. Now and then the model she calls declines a passage for policy reasons, and she wants another model to get a try without writing her own retry loop.

The Claude API's beta Messages API offers this through the `fallbacks` parameter on a `POST /v1/messages` request, typed as `BetaFallbacksParam`. It is a server-side retry on one or more substitute models, used when the requested model declines for policy reasons. It is opt-in, so Priya has to add it to the request herself.

The value takes one of two forms. The first is an array of `BetaFallbackParam` entries, each naming a substitute model:

```json
"fallbacks": [{ "model": "<substitute model>" }]
```

The second is the string `"default"`, which requests the requested model's server-defined default fallback configuration:

```json
"fallbacks": "default"
```